# Troubleshooting sign-in and access errors with Claude Code `--teleport` and cloud sessions

A Claude Code cloud session runs on cloud infrastructure instead of your machine, and `claude --teleport` is one of the ways to move work between such a session and your terminal. Cloud sessions are available on Pro, Max, Ultra, and Team plans, and to Enterprise users whose seat includes Claude Code.

## Symptom: `Remote Control session expired` or `Access denied`

**Cause.** You may see these messages even though you never asked for Remote Control. `--teleport` connects through the Remote Control session infrastructure that cloud sessions also use, so authentication and session-expiry failures are reported in Remote Control wording. The token behind the connection is short-lived and scoped to your account.

**Fix.**

1. Run `/login` locally so that your credentials are refreshed.
2. Reconnect.
3. Confirm that the account you are signed in to is the one that owns the session.

## Symptom: `Remote Control may not be available for this organization`

**Cause.** An Owner has not enabled cloud sessions for your organization. The missing step belongs to an Owner, so take this one to them.

## Symptom: `Sign in again to load this session`

**Cause.** A cloud session can ask you to sign in again after you connect your computer to it. This can happen even when the **Require trusted devices** setting is off.

**Fix.** Move the work to a new cloud session:

1. If the current session can push to a repository, sign in and ask Claude to commit and push your work.
2. Start a new cloud session from the pushed branch, and do not connect your computer to it.